**Prompt caching rates for Claude Haiku 5.5**

With Claude Haiku 5.5, prompt caching has three billable operations, each priced per million tokens (MTok) in two prompt-length tiers:

| Operation | Prompt up to 100,000 tokens | Prompt over 100,000 tokens |
| :--- | :--- | :--- |
| 5-minute cache write | $0.125 / MTok | $0.625 / MTok |
| 1-hour cache write | $0.20 / MTok | $1 / MTok |
| Cache read | $0.01 / MTok | $0.05 / MTok |

In either tier, the 1-hour write is the most expensive operation and the read is the cheapest.